**Questions and answers on Claude Code 2.1.275: artifacts, VS Code and Claude Tag**

Each answer describes what changed on September 17, 2026, in Claude Code 2.1.275.

*What did the Artifact tool start asking for on a first publish?*
It asked for a tab icon given as one word, in place of an emoji favicon.

*If someone was given edit access to a shared artifact, did Claude still make a copy?*
The tool's guidance was changed so that Claude updates the shared page in place. Publish and read results also began reporting who can open the page and what the owner's Share menu offers.

*Could part of a proposed edit be rejected in VS Code?*
Yes. The extension's proposed-change diff tab gained accept and reject buttons beneath every change.

*What else did the VS Code extension gain?*
A saved memory could be viewed, edited and deleted within the Memory dialog, an attached image could be sent with no text, and the MCP servers dialog offered a Retry link when its server list failed to load.

*Who could extend a Claude Tag access bundle beyond member-only channels?*
An Owner could, through the new attach conditions in Claude Tag settings. They allowed a bundle to apply also in Slack Connect channels or channels with guests.

*Which credential presets were new for access bundles?*
In Claude Tag admin settings, a bundle's Credentials tab added Google Cloud Monitoring, Cloud Logging, Amazon SNS, Amazon CloudWatch and CloudWatch Logs. Datadog presets were added for the US1-FED, US3, AP1 and AP2 sites.

*Did a new Datadog connection reach the whole Datadog API?*
No. New connections were restricted to Datadog's read and query API routes.